Two kinds of location can serve as the single home for a self-hosted Claude Managed Agents (beta) agent's final files, and both must be writable by the worker's file tools and stated as a full path in the system prompt. The first is inside the working directory, like `/workspace/outputs` under `/workspace`. The second is anywhere else, which is open to SDK workers alone. For that case, list the directory in `allowed_roots` (TypeScript: `allowedRoots`; Go: `AllowedRoots`).